An IT administrator at a school, Gideon, has a wireless network that drops out in one wing every afternoon. He describes it to Claude and gets a tidy, well-formatted answer that blames the router and looks no further.

Gideon had specified the format he wanted. For a complex problem he should also add process steps, which are step-by-step instructions for Claude to follow before it answers. They are the right addition for troubleshooting complex problems, decision-making scenarios, critical thinking tasks, and any situation where Claude should consider multiple angles. His case is troubleshooting.

```
Diagnose the afternoon wireless dropouts. Follow these steps:
1. List possible hardware causes
2. List possible configuration causes
3. Consider how afternoon usage patterns could contribute
4. Consider the building layout
5. Rank the causes and suggest what to check first
```

The steps direct Claude to examine several explanations before ranking them.